An IT generalist at a logistics firm, Hana, has a Zoom Team Chat bot that behaves well on her workstation and fails once it is moved to the company's live server. She wants a short list of things to check.

The Team Chat troubleshooting guide in the partner-built Zoom plugin for Claude (anthropics/knowledge-work-plugins) lists four common causes under "Works locally but not in production".

First, environment variables may not be set. Hana can verify that they exist:

```bash
echo $ZOOM_CLIENT_ID
echo $ZOOM_CLIENT_SECRET
echo $ZOOM_BOT_JID
```

Second, the endpoint may use HTTP instead of HTTPS, and Zoom rejects HTTP endpoints. Third, there may be a port binding issue, fixed by taking the port from the environment:

```javascript
const PORT = process.env.PORT || 4000;
```

Fourth, the credentials may exist while the wrong `.env` file is loaded at runtime.